**Coming from Python, where I pass keyword arguments to `client.messages.create`. How does the same call look in Rust?**

In the Rust SDK, which is in beta, you assemble the parameters with a builder and then await the request:

```rust
use anthropic::{
    Client,
    types::messages::{MessageCreateParams, MessageParam, Model},
};

#[tokio::main]
async fn main() -> anthropic::Result<()> {
    let client = Client::from_env()?;
    let params = MessageCreateParams::builder()
        .model(Model::ClaudeOpus5_6)
        .max_tokens(1024)
        .messages([MessageParam::user("Name three uses for a hash map")])
        .build();
    let message = client.messages().create(params).await?;
    println!("{}", message.text());
    Ok(())
}
```

`Client::from_env()?` creates the client. `MessageCreateParams::builder()` takes the model (Claude Opus 5.6 here), the token limit and the messages, and `.build()` finishes it. `client.messages().create(params).await?` sends the Messages API request, and `message.text()` gives you the reply to print. Because `main` returns `anthropic::Result<()>`, the `?` operator works on both fallible steps.